**Get User Profile with curl**

Get User Profile, a beta endpoint of the Claude API, can be called directly at `api.anthropic.com` with curl. The command puts the profile's ID (a `uprof_...` string held in `$USER_PROFILE_ID`) in the URL, sets `anthropic-version` to `2026-10-21`, and passes the API key from `$ANTHROPIC_API_KEY` as a bearer token in the `Authorization` header.

```bash
curl https://api.anthropic.com/v1/user_profiles/$USER_PROFILE_ID \
    -H 'anthropic-version: 2026-10-21' \
    -H "Authorization: Bearer $ANTHROPIC_API_KEY"
```